On HIPAA, the Messages API has a single-word status: "Eligible". It applies to `/v1/messages`, the endpoint that developers call to prompt Claude models directly, and no additional details accompany it. The API's other data handling status, zero data retention, says more, since it mentions restrictions for a group called Covered Models and describes its scope as standard calls for generating Claude responses. Neither of those additions appears in the HIPAA entry.